**Would putting `gov.uk` in `allowed_domains` let my Claude Managed Agents search tool reach every site under that suffix?**

The API rejects that entry. Managed Agents (beta header `managed-agents-2026-04-01`) doesn't accept bare top-level domains or registry suffixes such as `com`, `co.uk`, or `gov.uk` in the domain lists of `web_search` and `web_fetch`. List full domains instead, such as `example.co.uk`.

Both `allowed_domains` and `blocked_domains` also reject:

- IP addresses in any form: IPv4, IPv6, bracketed, or numeric shorthand like `127.1`
- single-label names such as `intranet`
- domains containing credentials or whitespace
- labels that start or end with a hyphen
- `localhost`, and hosts ending in `.localhost`, `.local`, `.internal`, `.localdomain`, or `.invalid`

In place of an IP address, use the site's domain name.